A token, call or time limit on Claude API tasks needs a check against recorded tasks before it is set. The developer counts two things: how many recorded tasks the limit would have ended, and how many of those were answered correctly. The limit is then placed above what healthy tasks need. This applies to `max_tokens`, a cap on calls per task and a task timeout alike.